Video Editor AI is a plugin listed in the Claude marketplace. Its listing calls it a "Clip editing studio" and says that it trims and edits a video from the user's MegaScenes library. The edits that the listing names are cuts, transitions and effects, and the result is saved as a finished MP4. According to the same listing, the plugin's initial renderer contains no generative media model.